While wiring a help-desk agent to Slack, a developer imports `VaultCreateParams` and then looks for `CredentialCreateParams` beside it in the same package. The Anthropic Java SDK places them one level apart. For Claude Managed Agents (beta), a vault is the container for MCP server credentials, and `VaultCreateParams` sits in `com.anthropic.models.beta.vaults`. The credential classes are in the subpackage `com.anthropic.models.beta.vaults.credentials`:

```java
import com.anthropic.models.beta.vaults.credentials.BetaManagedAgentsMcpOAuthCreateParams;
import com.anthropic.models.beta.vaults.credentials.BetaManagedAgentsMcpOAuthRefreshParams;
import com.anthropic.models.beta.vaults.credentials.BetaManagedAgentsMcpOAuthRefreshUpdateParams;
import com.anthropic.models.beta.vaults.credentials.BetaManagedAgentsMcpOAuthUpdateParams;
import com.anthropic.models.beta.vaults.credentials.CredentialCreateParams;
import com.anthropic.models.beta.vaults.credentials.CredentialUpdateParams;
```

These six imports cover adding an MCP OAuth credential with its refresh settings and rotating it afterwards with new tokens.